**Q: I'm a first-year grad student and my advisor mentioned Claude Science. What can I actually do with it?**

Claude Science is Anthropic's offering for scientific research, and as described on December 15, 2026, it covers three main kinds of work. You can search scientific databases. You can run analyses that take hours, as well as GPU jobs, on your own computing clusters. And you can turn raw data into reproducible figures. Each figure arrives with the code that generated it, so you or your advisor can read that code and check how the result was reached.